**`\u003c` in a `<script>` data block**

The sequence `\u003c` replaces every `<` when a custom eval or hillclimb page in the `claude-api` skill embeds its data as JSON inside a `<script>` block. Encoding is the first half of the rule. The second half governs display: values are rendered with `textContent`, and `innerHTML` is never used. In JavaScript:

```js
// build script
const embedded = JSON.stringify(data).replace(/</g, "\\u003c");

// in the page
cell.textContent = value;
```